**How many messages do I get per window on Claude for Government?**

There isn't a message count, because Claude for Government doesn't measure usage in messages. Every message you send to Claude takes an amount of your allowance that is proportional to the work required to answer it.

A short question asked in a brand-new conversation costs very little. A message in a long conversation costs more, and so does a request that makes Claude produce a lot of output. Two people on the same seat tier (the allowance package assigned by an administrator) could send the same number of messages and still see very different usage in their 5-hour and 7-day windows.